**"Storage can't be attached for transcripts yet." My EFS roles aren't the fixed-name kind. Can I fix this myself?**

That message goes to your Anthropic account team. With Enterprise Frontier Safeguards (EFS, beta), when a customer-owned bucket without fixed role names (names like `anthropic-efs-ingest`) is refused under **Safety Case and Transcript storage**, you normally correct whatever the failed checks list and save the workspace again.

Three outcomes call for the account team instead:

* The sole failed check begins "Another organization's External Storage".
* The message says the bucket can't store Cases and transcripts.
* The message says storage can't be attached for transcripts yet, as yours does.